**My Zoom token refresh went through. I'm guessing I should save the new refresh token too and throw away the old one, rather than only swapping the access token?**

Your guess matches the guidance. After a successful refresh, the MCP setup guide in the partner-built Zoom plugin for Claude says to replace the stored access token, replace the stored refresh token, and treat the refresh token you just used as spent. One more step applies if you inject tokens through environment variables: update `ZOOM_MCP_ACCESS_TOKEN`, the variable used by the main Zoom MCP connector, with the new access token, then restart Claude Code or re-enable the plugin.